**Measuring progress toward program outcome targets**

Knowing whether a program is reaching its outcome targets takes records that follow people from intake through training, certification, job placement and retention milestones. After building a program design toolkit in Excel, Claude can be asked to capture those records in fields, add status dropdowns, and calculate progress toward the targets automatically. The request should tie the new sheet to the workbook's evaluation framework. What Claude designs in response is a participant tracking sheet.